**`rbac_roles()` in the Anthropic Rust SDK**

`client.beta().organization().rbac_roles()` gives read access to an organization's RBAC (role-based access control) roles in the Anthropic Rust SDK. The beta resource has two methods: `retrieve(RbacRoleRetrieveParams)`, which calls `GET /v1/organizations/rbac_roles/{rbac_role_id}` and returns `BetaRbacRole`, and `list(RbacRoleListParams)`, which calls `GET /v1/organizations/rbac_roles` and returns `Page<BetaRbacRole>`. It offers no create, update or delete method.

```rust
// params: RbacRoleListParams
let roles = client
    .beta()
    .organization()
    .rbac_roles()
    .list(params)
    .await; // Page<BetaRbacRole>
```